A developer who wants users to see how Claude got to an answer, and not only the answer itself, can display a condensed account of the reasoning while the response streams in. The summary appears on screen first and the final text follows it. On the Claude API, this pattern is called streaming thinking summaries.